**Reference card: the two-document prompt template for Claude**

*Applies to:* current Claude models, including Claude 4.6 and later models and Claude Haiku 4.5, when a prompt carries large documents or data-rich inputs of 20k+ tokens. At that size, the arrangement of the prompt needs care to get the best results.

*Template:*

```xml
<documents>
  <document index="1">
    <source>annual_report_2023.pdf</source>
    <document_content>
      {{ANNUAL_REPORT}}
    </document_content>
  </document>
  <document index="2">
    <source>competitor_analysis_q2.xlsx</source>
    <document_content>
      {{COMPETITOR_ANALYSIS}}
    </document_content>
  </document>
</documents>

Analyze the annual report and competitor analysis. Identify strategic advantages and recommend Q3 focus areas.
```

*Parts:*

| Part | What it holds |
| --- | --- |
| `index="1"`, `index="2"` | The number of each file |
| `<source>` | The file name, such as `annual_report_2023.pdf` |
| `<document_content>` | The text of the file |
| `{{ANNUAL_REPORT}}`, `{{COMPETITOR_ANALYSIS}}` | Placeholders for the variable text |
| The last line | The analysis request |

*Metadata.* Any other detail about a file gets a subtag of its own next to `<source>`. Keeping such labels outside `<document_content>` makes it clear what describes the document and what belongs to it.

*Order.* The long material sits near the top. The query, the instructions and any examples come underneath it. This arrangement improves performance across all models.

*Size of the effect.* In tests, moving the query to the end raised response quality by up to 30 percent, especially with complex inputs made of several documents. The figure is an upper bound from those tests, so a particular prompt may gain less.